Copying an agent configuration from a colleague's project saved the developer of a veterinary appointment assistant an afternoon. A week later, token costs on Claude Managed Agents look higher than the standard model rates would predict.

Two inherited settings are worth inspecting, since each one raises what session tokens cost:

- `model.speed` set to `"fast"` brings in fast mode premium pricing.
- `model.inference_geo` pinned to `"us"` applies the data residency multiplier, billing tokens from sessions that run this agent at 1.1x the standard rates. US-only inference on the Messages API carries that same multiplier.

For Claude Opus 5.6, the 1.1x multiplier turns the $4 / MTok input rate into $4.40 and the $20 / MTok output rate into $22 (MTok is one million tokens). The developer should keep each setting only if the assistant needs it.